**Alerts on a Linux laptop, none over SSH**

Farid administers servers and wants Claude Code to alert him when it is waiting for input. The setup works on his Ubuntu laptop but shows nothing when he uses it over SSH.

He is using a Claude Code `Notification` hook, a shell command that runs when Claude is waiting for input or permission. On Linux, the hook object in `~/.claude/settings.json` is:

```json
{
  "type": "command",
  "command": "notify-send 'Claude Code' 'Claude Code needs your attention'"
}
```

`notify-send` requires a desktop notification daemon. Headless servers, SSH sessions and most containers don't have one, which explains the silence. When no notification appears, Farid should first test the command directly:

```bash
notify-send 'Claude Code' 'test'
```

If the command isn't found, he installs the `libnotify-bin` package on Debian and Ubuntu, or the equivalent on another distribution.